When an employee at a manufacturing company transfers to a new department, the HR system fires a webhook. The developer wants its handler to place that person on the department's team in Claude Enterprise without an administrator touching settings.

Since the employee already belongs to the organization, the Admin API's add-member request fits. `POST /v1/organizations/rbac_groups/{rbac_group_id}/members` adds an organization member to a group by `user_id`, and it requires an Enterprise Admin API key with the `write:rbac_groups` scope. In the Python SDK's beta namespace:

```python
client = anthropic.Anthropic()

member = client.beta.organization.rbac_groups.members.add(
    "rbac_group_01UvWxYzAbCdEfGhIjKlMn", user_id="user_01AbCdEfGhIjKlMnOpQrSt"
)
print(member.user_id, member.email)
```

The person is identified by user ID, so the handler needs that value at hand. The response is an `rbac_group_member` object containing `rbac_group_id`, `user_id`, `email` and `created_at`.